An engineer at a real-estate listings site maintains an internal gateway that tags outgoing Claude API calls by URL path. She is adding a listing-description writer and wants the tags to show which data handling terms go with each new path.

The writer uses Claude Managed Agents, which is in beta and requires the header `managed-agents-2026-04-01`. Its data handling terms have two parts. Managed Agents is not eligible for zero data retention (ZDR), apart from self-hosted Managed Agents under Legacy ZDR. It is also not eligible for HIPAA, across all of its sub-features.

Three endpoints fall under those terms:

- `/v1/agents`
- `/v1/sessions`
- `/v1/environments`

She can give all three paths the same tag in the gateway. For `/v1/sessions` she might add a note that sessions are stateful resources and that their transcripts stay until they are deleted.